**Q: How does Anthropic's Terraform provider show that a Workspace allows inference in any geo?**

It shows this through `allowed_inference_geos`, a read-only field inside the `data_residency` nested attribute of the `anthropic_workspace` data source. The field is a List of String containing the permitted inference geo values, and 'unrestricted' means that all geos are allowed. Because the Terraform attribute is always a list, the API value "unrestricted" appears as a one-element list:

```
["unrestricted"]
```

A Workspace that allows every geo therefore reads as that list in Terraform rather than as the bare string "unrestricted".